**I work in ML, and I'd assumed scaling laws only really showed up for text-trained language models. Epic trains on health records, so presumably they don't see the same pattern?**

According to Epic, they do. Seth Hain, Epic's SVP of R&D, said at Anthropic's "The Briefing: Enterprise Agents" that Epic was seeing scaling laws apply to its medical event models "in the same way they apply to natural language models." Medical event models are AI that Epic was building internally, trained specifically on real-world health records rather than general web text. The observation is Hain's report of what Epic was seeing at the time of that conversation with Anthropic's Jonathan Dahlberg, and he followed it by saying, "There's so much potential here."